`tiktoken` figures are an unsafe basis for a Claude token budget, meaning a planned allowance of tokens for prompts. The library is OpenAI's tokenizer, not Claude's, and it undercounts Claude tokens. A budget built from it comes out low by about 15-20% when the input is typical text. With code or non-English input the gap is much larger. Accurate numbers for such a budget come from the Claude API's `count_tokens` endpoint, called with the model ID that inference will use.